A recruiting tool's signup flow sends a welcome prompt to Claude seconds after a new employer's record is ready. For the newest employer the call came back with `storage_not_approved`, while older accounts work normally.

The tool uses Enterprise Frontier Safeguards (EFS), in beta on Claude Models on Google Cloud (Google managed), where every request carries the end customer's user profile ID. For `storage_not_approved`, check that the request names an active profile. That means confirming that the `anthropic-user-profile-id` header holds the employer's ID and that the profile's `programs.efs.status` is `active`. The Python SDK shows the status:

```python
client = anthropic.Anthropic()

profile = client.user_profiles.retrieve(profile_id)

print(profile.programs)
```

Timing is the other thing to consider. A new profile can take a minute or more to reach Google Cloud, so if the ID and status are right, the developer should wait and send the welcome prompt again.